**`/v1/organizations/workspaces/{workspace_id}`**

`/v1/organizations/workspaces/{workspace_id}` addresses one Workspace in the Claude platform's beta organization API, with `{workspace_id}` standing for the Workspace in question. Sent with `GET`, the request is Get Workspace and retrieves that single Workspace. Sent with `POST`, the request is Update Workspace and changes it. The path is identical for both operations.

```
GET  /v1/organizations/workspaces/{workspace_id}
POST /v1/organizations/workspaces/{workspace_id}
```